**A pre-release checklist for a model upgrade**

A QA engineer at a meal-kit delivery company must sign off on moving the support backend from Claude Sonnet 5.5 to Claude Sonnet 5.6. A smoke test passed, but she doubts that it covered everything. Nine changes in Claude Sonnet 5.6 can break code written for Claude Sonnet 5.5, and they make a natural test plan:

1. Thinking can't be disabled.
2. Responses can start with thinking blocks.
3. Editing earlier turns returns an error by default.
4. Structured outputs have a new stop reason for rare schema mismatches.
5. Most nonstandard schema keywords return an error.
6. Computer use requires the toolset.
7. The advisor tool (beta) accepts fewer advisors.
8. Some MCP server names return an error.
9. Extended batch output isn't available.

The second item can break code with no API error, so it needs a test that inspects the response itself.